**Q: Can I put something clickable in the Claude Code status line? I'd love a shortcut to my repo on GitHub.**

Yes. The status line is the customizable bar at the bottom of Claude Code that shows whatever your configured shell script prints, and that output can include a link. A typical use is showing the project's repository name as a link to its GitHub page, next to the model name.

To follow the link, hold a modifier key while you click: Cmd on macOS, or Ctrl on Windows and Linux. The repository page then opens in your browser. Your script makes the text clickable by wrapping it in OSC 8 escape codes, which pair the visible text with a URL.